Ingrid runs release engineering for a mobile game's backend. She would like to see how an automated reviewer judges her team's changes before it has any say over merging.

The pull request review crew from anthropics/claude-quickstarts starts that way. Its default setting in `crew.toml` is:

```toml
mode = "observe"
```

In observe mode, the crew's comment and `report.json` say how many people the crew would ask for. It changes nothing but its one comment and its neutral mark check (`review-crew / mark`), and Ingrid's branch rules stay as they are.

The crew's CI README advises watching a few weeks of pull requests before turning on enforce mode, the mode in which the crew asks for reviewers. It says to look hardest at the pull requests that the crew would have let through with no person.